A developer at an online language school has been asked to ship a Mac desktop app where tutors and students meet over video inside the school's own interface. She wants Claude's help and needs to know which guidance fits that job.

The match is the `zoom-video-sdk-macos` skill. It is part of the partner-built Zoom plugin in Anthropic's `knowledge-work-plugins` GitHub repository, at `partner-built/zoom-plugin/skills/video-sdk/macos/SKILL.md`. The Zoom plugin is a Claude plugin for planning, building, and debugging Zoom integrations, and this skill covers the Zoom Video SDK for macOS native desktop apps.

Its description says to use it "when building custom macOS video sessions with native UI control, tokenized join, and desktop-oriented media/device workflows." Her project is a custom desktop video session app for macOS, so it falls within that scope. To get the skill, she installs the `partner-built/zoom-plugin` directory as a local Claude plugin.